**What a client needs at construction time**

An SDK client for Claude Models on Google Cloud (Anthropic managed) derives its own endpoint. These clients are in beta, and they reach the Anthropic-operated Claude API through a Google Cloud project. The developer's part is to provide the inputs; writing the URL into SDK code is always wrong. The three inputs differ in what happens when they go missing.

The location is the forgiving one. With `ANTHROPIC_GOOGLE_CLOUD_LOCATION` unset it is `global`, which is also the value to keep.

The project ID has a chain of fallbacks. After `ANTHROPIC_GOOGLE_CLOUD_PROJECT` comes `GOOGLE_CLOUD_PROJECT`, and after both comes the project reported by Application Default Credentials, Google's mechanism from which the client also gets its access token. That last step works only if the credential type carries a project.

The workspace ID has no default. A client given neither a workspace ID nor a base URL (`ANTHROPIC_GOOGLE_CLOUD_BASE_URL`) raises an error. Two route families don't need the ID: organization-level paths starting with `/v1/organizations/`, and the user profile routes at `/v1/user_profiles`.

Arguments to the constructor beat the environment. In Python:

```python
from anthropic import AnthropicGoogleCloud

client = AnthropicGoogleCloud(
    project="my-project",
    workspace_id="wrkspc_...",
)
```

Ruby uses the same two names, `project` and `workspace_id`. TypeScript and PHP keep `project` but write `workspaceId`. Go capitalizes to `Project` and `WorkspaceID`. C# sets `Project` and `WorkspaceId` on `GoogleCloudClientOptions`. With the code above, a different project exported in the shell changes nothing, because the explicit value is the one used.